**Three diagram skills in the Lucid plugin for Claude, compared**

The Lucid plugin in the Claude marketplace has three skills that are each tied to a particular kind of diagram. The comparison below follows their descriptions in the marketplace listing.

| Skill | What it produces | When it applies |
|---|---|---|
| lucid-create-flowchart | Lucid flowcharts and process maps, new or edited | The requested view shows process steps and decisions |
| lucid-diagram-bpmn | Lucid BPMN 2.0 diagrams, new or edited | The user explicitly requests BPMN or invokes the skill |
| lucid-audit-artifacts | Evidence-based Lucid diagrams and supporting views | An audit or compliance documentation request |

The first two both deal with processes, so their conditions matter. The flowchart skill is chosen by the content of the view: steps and decisions. Its work includes ownership swimlanes (lanes that group steps by owner), inserting steps and reorganizing branches. The BPMN skill is chosen by the user's explicit request for that notation, or by the user invoking lucid-diagram-bpmn. It covers four diagram types in BPMN 2.0, namely process, collaboration, choreography and conversation diagrams, and it can start from a description or from an existing model.

The third skill is set apart by the purpose of the request. For audit or compliance documentation, lucid-audit-artifacts creates views of subjects such as scope boundaries, protected-data flows, network topology, controls and ownership.

Ownership thus turns up in two of the descriptions. In lucid-create-flowchart it is the basis of swimlanes, and in lucid-audit-artifacts it is one of the subjects that a diagram or supporting view can document.